A developer working on a research assistant for a newsroom already uses an Anthropic SDK in his backend. For Claude Managed Agents, though, he has been building raw HTTP requests to create agents and start sessions, because he assumed that the library didn't reach those endpoints.

The Anthropic SDKs include Managed Agents support, in beta. It covers these endpoints and related resources:

```
/v1/agents
/v1/sessions
/v1/environments
```

He can move his hand-built requests onto the SDK he already has. To locate the right class or method, he searches his language's SDK repository on GitHub for `BetaManagedAgents`, `beta.agents`, `beta.sessions`, or the equivalent namespace in that language. The word "beta" appears in those search terms because the support is beta.